**Customer-supplied OAuth client**

A customer-supplied OAuth client is one that an enterprise customer provides itself for a Claude connector, instead of connecting through the OAuth application everyone else uses. It comes up in two cases. If the connector's listing asks for credentials entered at connection time, every customer supplies its own client. If an administrator adds the remote MCP server as a custom connector, that administrator can enter a client too.